**Refusals only matter for live chat requests, correct? Our Claude workload is mostly batch jobs plus some Managed Agents, so I skipped refusal handling.**

That assumption doesn't hold. A refusal, where a Claude model declines a request, isn't limited to a single interactive call. On Claude Platform it can also appear in batches, in threads, in compaction, and in Managed Agents, so both of your workloads can encounter one.

Claude's Refusal responses reference covers the fields of a refusal, when it arrives, and how it shows in each of those four places. Read the parts on batches and Managed Agents, then add a check so your pipeline recognizes a declined request there.